`POST /v1/sessions` creates a session in Claude Managed Agents (beta) when you use curl. A session replaces the Claude Agent SDK's `async with ClaudeSDKClient(...)` or `query(...)`, and after creating it you send and receive events. The equivalents are:

- Python: `client.beta.sessions.create(...)`
- C#: `client.Beta.Sessions.Create(...)`
- Go: `client.Beta.Sessions.New(...)`
- Java and Rust: `client.beta().sessions().create(...)`
- PHP: `$client->beta->sessions->create(...)`
- CLI: `ant beta:sessions create`